Detecting a specific error code in a Claude API stream takes a comparison, because the code's own class doesn't catch an error event (an error sent after streaming starts). The value to match is, for example, `"enforced_spend_limit_reached"`, written `ErrorCode::EnforcedSpendLimitReached` in Rust, `anthropic.ErrorCodeEnforcedSpendLimitReached` in Go and `:enforced_spend_limit_reached` in Ruby. With the latest SDKs, read the code through `error_code()` in Rust, `ErrorCode()` in Go, `getErrorCode()` in PHP, `errorCode().orElse(null)` in Java, `ErrorCode` in C#, `errorCode` in TypeScript or `error_code` in Python:

```python
client = anthropic.Anthropic()

try:
    with client.messages.stream(
        model="claude-opus-5-6",
        max_tokens=1024,
        messages=[{"role": "user", "content": "Hello, Claude"}],
    ) as stream:
        for text in stream.text_stream:
            print(text, end="", flush=True)
except anthropic.APIStatusError as e:
    if e.error_code != "enforced_spend_limit_reached":
        raise
    print("\nMonthly spend cap reached")
```